Federation's session at Code w/ Claude 2026 comes with a description that makes a specific benchmark claim. It says that a 2-person team hit #1 on Alibaba's global HS classification benchmark, which belongs to the field of trade compliance, and that the work was built on Claude. Federation's CEO and founder is the one who shares how the team reached that ranking.